**Briefing: the Domino's India plugin for Claude**

Domino's India is a plugin listed in the Claude marketplace on claude.com. Its purpose is to let a person find, customise and order Domino's meals from inside a conversation with Claude. The listing's tagline reads: "Discover, customise, and order your favourite Domino's meals—all without leaving the conversation."

*What it is.* The listing describes the plugin as a "Domino's India ordering MCP (India only)." MCP stands for Model Context Protocol, the standard through which Claude connects to outside services and calls their tools. The geographic limit is explicit: the plugin works in India and nowhere else.

*What the listing says it does.* According to the marketplace listing, a user can look through the latest menu, adjust a meal to their liking, unlock offers and place an order. The listing frames these for occasions such as quick lunches, late-night cravings and weekend celebrations.

*When sign-in is needed.* Access comes in two levels. Browsing the menu and looking up a store may work without signing in. The listing says "may," so these two activities are not guaranteed to be available to a signed-out user. Every transactional tool and every tool that handles personal data requires an OTP-authenticated session, meaning a session in which the user has been verified with a one-time password (OTP). A user in India might therefore be able to view the menu before authenticating, but must be in an OTP-authenticated session before completing any transaction.